**Invalid targets in Claude connector file transfers**

An invalid target is one whose host, query, header, or field breaks a rule for file transfers with Claude. A target is the object in an MCP server's response, under the experimental `io.modelcontextprotocol/files` extension, that says where Claude sends or gets one file. The result depends on the direction. For an upload, Claude refuses the server's whole response, so the targets for other files in that response are refused as well. For a download, Claude either leaves that target's file out of the result or replaces the result with an error.